**Choosing a level for a Claude Opus 4.7 desktop agent**

Which level should an agent on Claude Opus 4.7 use when it drives a desktop? For ordinary work, internal benchmarking points to `high`. If the agent processes a large volume of tasks, or cost is a main concern, the suggestion shifts to `low`. Both are values of the `effort` setting, and the guidance covers the `computer_20251124` tool, the only computer use version this model supports, which needs a beta header.